The crew-scheduling tool server at a regional theater company answers at an address that resolves only on the office network. A developer building a stage-manager assistant on Claude Managed Agents (beta) tested the address from her desk, saw it respond, and planned to give it to the agent's MCP connector.

Her test ran from the wrong place. The MCP connector, which links an agent to Model Context Protocol (MCP) servers, opens its connections from Anthropic's side. What counts is whether Anthropic can reach the server, so the server has to expose an HTTP endpoint that is reachable in one of two ways: directly, or through an MCP tunnel.

If she wants neither, a self-hosted sandbox offers another route: its worker acts as the MCP client, and the server's tools are declared on the agent as custom tools.